Nothing in a Notion workspace is reachable by Claude through Claude Tag until it has been explicitly shared. Access is granted for specific pages or databases, by sharing each one that Claude should read with an integration made for the purpose. That integration is a Notion internal integration, and its secret is the credential that the Claude Tag Notion connector uses.